A shell that you normally use for Messages API calls may be the wrong starting point for managing telemetry. On the Claude API, adding, changing, or deleting an OpenTelemetry destination, which tells the API where to send spans, can fail if the SDK or the CLI authenticates with an API key instead of your sign-in or token. Both tools make that substitution when they find the key in the environment, so leave `ANTHROPIC_API_KEY` unset for these requests.